The director of a community food bank has finished thinking through next year's plan and now needs things she can show: a look at the numbers, a budget sheet, slides for the board and a rough version of a volunteer sign-up site. She would prefer to stay in the chat where the plan took shape.

Anthropic said on November 20, 2025 that the Claude apps support this building stage. Right in the conversation, Claude can run analysis, create polished documents, spreadsheets and presentations, or help a user prototype websites and interactive tools. A prototype here is an early working version. The director can ask Claude in that same conversation to analyze the figures, create the spreadsheet and the presentation, and help her prototype the site.